**A computer ignores the console despite the organization ID settings**

Claude Code on a managed computer can disregard the Enterprise Admin Console even though `allowedAdminConsoleOrgUUIDs` or `forceLoginOrgUUID` holds the organization's ID. Neither setting overcomes one particular conflict in the computer's managed settings. An administrator who sees console settings having no effect in the terminal should look there for a policy helper, because a computer that uses one ignores the console.